`reclaim_older_than_ms` and `auto_stop` cover failure recovery and shutdown on the mid-level work poller for self-hosted Claude Managed Agents environments. The first re-claims work items still leased to a worker that has died. The second posts a stop signal after the poller's iterator exits, and it should be `False` whenever the container you launch makes the stop call itself. A Python example:

```python
client.beta.environments.work.poller(
    environment_id=environment_id,
    environment_key=environment_key,
    reclaim_older_than_ms=2000,
    auto_stop=False,
)
```